**Q: I'd assumed `max_tokens` only limits the visible reply and that reasoning is free overhead. Still true on Claude Sonnet 5.6?**

Neither part holds. On Claude Sonnet 5.6, thinking is billed as output, and it counts toward `max_tokens` (`maxTokens` in the Java and PHP SDKs, `MaxTokens` in C# and Go). If thinking uses up the limit, the response ends with `stop_reason: "max_tokens"` before the model writes any text.

Have your code look at the stop reason before it assumes that an answer exists. In Python:

```python
print(f"Stop reason: {response.stop_reason}")
for block in response.content:
    if block.type == "text":
        print(block.text)
```

A `max_tokens` stop with no `text` block means that the limit was reached before the answer began.